Hana maintains a research-notes plugin in her spare time and has held back her release for weeks. She worries that once it's public she'll be stuck with whatever she shipped, with no way to improve it or take it down if her day job gets busy.

A listing in the Claude directory isn't frozen. After publishing, the developer can still update the plugin or the MCP server, and can delist it; Anthropic's "After publishing" page covers both. The developer portal at claude.ai/directory/manage shows the results. For a plugin bundle like Hana's, a newer version that doesn't pass leaves the published one unaffected. A plugin with the status **Delisted** isn't visible in the directory, and she can select **Relist plugin** to ask for it back.